When Anthropic has verified the identity of a plugin's developer, the Claude marketplace says, that developer's plugins are verified plugins. One plugin whose developer tier reads "Verified" is Sentry CLI, which provides skills for using Sentry's command-line interface to interact with Sentry from the command line.